Claude Enterprise procured through AWS Marketplace is a plan for claude.ai, the Claude chat product, and it is not an API platform. It is managed at claude.ai, and its account and migration behavior differ from those of Claude Platform on AWS. Direct Anthropic accounts are a further distinct offering. They cover the first-party Claude API and claude.ai plans, are billed by Anthropic, and are managed in the Claude Console and at claude.ai.